**`.orphaned-` and `.superseded-` transcript files in Claude Code**

A file called `<session>.orphaned-<timestamp>-<suffix>.jsonl` or `<session>.jsonl.superseded-<timestamp>` in `~/.claude/projects/<project>/` is an earlier transcript of that session. Claude Code set it aside in place of overwriting or deleting it. The session picker does not list these files. They are not permanent either: Claude Code deletes them once they are older than `cleanupPeriodDays`, the retention setting that defaults to 30 days.